Moving a Java agent from whole Claude messages to event streams requires no edit to the builder. Model, token limit, user message and tool stay as they were in `MessageCreateParams`. Only the loop over the Java SDK's beta tool runner changes. The version below receives `BetaMessage` objects; to get per-turn streams, iterate `runner.streaming()` with a `StreamResponse<BetaRawMessageStreamEvent>` variable and close each stream afterward.

```java
BetaToolRunner runner = client.beta()
    .messages()
    .toolRunner(MessageCreateParams.builder()
        .model(Model.CLAUDE_OPUS_5_6)
        .maxTokens(1024)
        .addUserMessage("What is 15 + 27?")
        .addTool(calculateSum) // a previously defined tool
        .build());

for (BetaMessage message : runner) {
    IO.println(message);
}
```